Carmen handles staff departures at a design agency with a script that edits Claude API keys, archives service accounts and removes users. One run ends in HTTP 403 with `api_key_requester_unconfirmed` in `error.details.error_code`, and she assumes nothing happened.

That assumption holds for only one of the three operations. The code means the Claude API could not confirm that the request came from her organization and refused a change to an API key. What remains depends on the request:

- Updating an API key: the key did not change.
- Archiving a service account: the account is archived, but some of its API keys are not.
- Removing a user: they are still a member, but may be signed out, and some of their API keys may be turned off.

Carmen can safely resend the same request. If the error persists, Anthropic support needs the response's `request_id`.